# Conversation at the whiteboard: web search in bulk

*Two engineers plan a job that collects current facts on several thousand products using the Claude Message Batches API, which runs Messages requests asynchronously.*

**Imani:** Before we commit, can a batched request search the web at all?

**Tobias:** It can. Every server tool works in a batch request: web search, web fetch, code execution, MCP connectors, advisor and tool search.

**Imani:** Does it behave like the synchronous Messages API we already use?

**Tobias:** The batch worker runs that same server-side agentic loop. One difference works in our favor. Nobody is holding a connection open, so a turn can run more iterations than a synchronous request would before it returns `stop_reason: "pause_turn"`.

**Imani:** My worry is concurrency. Thousands of requests searching at once could use up the organization's web-search rate limit.

**Tobias:** The worker throttles `web_search` per organization to prevent exactly that. Highly concurrent batch processing is kept from exhausting the limit.

**Imani:** Then I'll write a backoff wrapper for the throttled calls.

**Tobias:** Skip it. The batch retries throttled requests automatically, so there's nothing for our code to do there.

**Imani:** Is there a cost to the throttling?

**Tobias:** Time. A very large web-search batch might take longer to complete, so we shouldn't promise a tight delivery hour for the biggest runs.

**Imani:** And the pauses?

**Tobias:** They can still happen. More iterations per turn doesn't rule out `pause_turn`, so we check the stop reason on each result.